An integration test at a retail company opens a Cowork conversation in Claude Desktop, immediately calls the Compliance API, finds no such conversation, and raises a "recording broken" alert. The alert fires on most runs, and the conversation is there when someone looks later.

In Claude Enterprise organizations, new local sessions (those on users' machines) and new messages show up in Compliance API results after a short processing delay, typically within minutes. A session that is absent right after it starts is not necessarily uncaptured, and a recent message may likewise not be visible yet.

The fix is to wait and query `GET /v1/compliance/apps/sessions/local` again before concluding anything. Since "within minutes" describes the typical case and is no guarantee, repeated checks over a window serve the test better than a single check at a fixed moment.